**Libraries install, but web lookups come back empty**

A developer making a dependency-upgrade bot wants the agent to read release notes online. Package installs succeed and the MCP server responds, yet no search or page fetch ever returns content. Her `networking` value, in Python:

```python
{"type": "limited", "allow_package_managers": True, "allow_mcp_servers": True}
```

This is expected in a Claude Managed Agents (beta) cloud environment with `limited` networking. The flags `allow_package_managers` and `allow_mcp_servers` contribute no hosts to the `web_search` and `web_fetch` tools. Those tools depend on `allowed_hosts`, and when it lists no hosts, no call to either tool returns a page or a search result.

She needs to name the release-note hosts directly:

```python
{
    "type": "limited",
    "allowed_hosts": ["docs.example.com"],
    "allow_package_managers": True,
    "allow_mcp_servers": True,
}
```